**Q: What should I log from a computer use agent, and why bother?**

Record the full sequence of actions the agent takes, including screenshots at each step. Anthropic recommends this for any computer use deployment in its May 2026 article "Best practices for computer and browser use with Claude", as one of the safety practices to follow whether or not prompt injection classifiers are running. Anthropic gives three purposes. The logs let you detect anomalous behavior. They let you audit what happened when something goes wrong. They also let you build a feedback loop that improves your system's robustness over time.